**`anthropic.apiKey` and the other Java key sources**

`anthropic.apiKey` is a system property that supplies a Claude API key to the Anthropic Java SDK. On API version `2026-10-21` its value goes out as `Authorization: Bearer`, as do `ANTHROPIC_API_KEY` and `apiKey` on the `AnthropicOkHttpClient`, `AnthropicOkHttpClientAsync`, and `AnthropicBackend` builders. On the `FoundryBackend` builder, `apiKey` stays `x-api-key`. On `AwsBackend`, `BedrockBackend`, and `BedrockMantleBackend`, it was already a bearer token.